Keeping up with community legal skills in Anthropic's Claude for Legal involves three agents. A periodic check of watched registries for skills that are new or updated is performed by a scheduled agent, Registry Sync. Checking whether already-installed community skills have updates is the task of `/legal-builder-hub:auto-updater`, the Community Skill Updater. Suggestions drawn from recent activity in other plugins come from `/legal-builder-hub:related-skills-surfacer`, the Community Skill Recommender. All of them are part of the `legal-builder-hub` plugin.